**My prompts to the financial services Skills are usually one line, like "value this company." Is that enough?**

You will do better by spelling things out. With Claude for Financial Services Skills, a set of six research-preview Skills available only to Claude for Financial Services users granted access from a waitlist, the best practice is to be specific about your requirements. State three things clearly in the prompt: the company name, the type of analysis, and any particular parameters you need.

For example: "Build a comps analysis for ABC Corp with five public peers. Include valuation multiples and operating metrics for each peer." ABC Corp is the company, comps analysis (peer benchmarking) is the analysis type, and the peer count and table contents are the parameters. "Value this company" supplies none of those.